**I always assumed you have to paste the API key into the Anthropic PHP client's constructor. Is that the normal way, and what's the argument called?**

The argument is `apiKey`, but passing it is the exception. The Anthropic PHP SDK accepts an explicit key like this:

```php
use Anthropic\Client;

$client = new Client(apiKey: 'your-api-key');
```

Reserve that form for cases where you must inject one specific key into the client. It isn't required: a plain `new Client()` resolves credentials from `ANTHROPIC_API_KEY`, `ANTHROPIC_AUTH_TOKEN`, or a profile from `ant auth login`, and that default is preferred for local development. Whichever way you build it, the `$client` object is what you then use for Claude Managed Agents calls such as `$client->beta->agents->create`.